Changing the certificate option on a running Claude Enterprise MCP tunnel install is done by replacement: a second install takes the place of the first. The certificate option is the choice among a setup token, your own certificate authority (CA), and your own server certificate, which determines how much certificate work the tunnel stack's setup component performs.